**"Claude cannot access that resource"**

The **Add content from GitHub** dialog in Claude's GitHub integration displays "Claude cannot access that resource. If you know that it exists, you may first need to grant or request access here." when you pick a private repository Claude doesn't have access to yet, or paste its URL. The word **here** is a link that opens the Claude GitHub App installation page on GitHub. Once access is granted, pick the repository again.